If your Claude settings show a **Generate memory from chat history** setting in the updated layout, or list **Memory** under **Settings > Capabilities**, your account uses the legacy memory experience. Only a small number of Team and Enterprise organizations remain on it. Seeing **Settings > Memory**, or **Memory from chats** in **Settings > Your Claude**, means you have the new experience instead. People on the legacy version can still move memories from another AI provider into Claude through the built-in import flow, an experimental feature on the web and Claude Desktop.